**The `subagents/agent-<id>` subpath**

`subpath: "subagents/agent-<id>"` identifies a subagent's transcript in a Claude Agent SDK `SessionStore`, the adapter that mirrors session transcripts to your own backend. The SDK passes a `SessionKey` to `append` and `load`, and `subpath` is the optional field on it. When the SDK mirrors a subagent transcript, it sets that field to `subagents/agent-` followed by the subagent's ID. The TypeScript key type:

```typescript
type SessionKey = {
  projectKey: string;
  sessionId: string;
  subpath?: string;
};
```